An engineering team uses the Claude API for two agents. One drafts weekly release notes from merged changes. The other writes database migration scripts, where a mistake costs a day of repair. The team lead has to decide how hard Claude should work on each and does not want to pick values at random.

The effort parameter, which balances thoroughness against token efficiency on models that support it, has two useful reference points. `medium` is often a favorable balance, which makes it a sensible choice for the release notes:

```
output_config: {effort: "medium"}
```

`max` is the value to use when correctness matters more than cost. The migration agent matches that description, since extra tokens are cheaper for this team than a broken schema:

```
output_config: {effort: "max"}
```

In both cases the value goes inside `output_config` on the request, so each agent carries its own setting.